**Sizing the work for a hand-built computer use integration**

I lead a small team and have to estimate a project on the Claude API's `computer_toolset_20260801`, with us handling the tool calls directly. Which pieces should go on the plan?

Plan on four, in this order:

1. A computing environment with a display, virtual or existing, for Claude to work on.
2. Action handlers: a function for every action type Claude might request, such as `screenshot` or `type`.
3. Tool call processing that pulls the calls out of Claude's response and runs them.
4. An agent loop around the second and third pieces, sending results back until Claude stops requesting actions.

Before building all of it, look at the computer toolset class in the Python and TypeScript SDKs, which is in beta. The tool isn't currently available in Claude Managed Agents.